**Q: An ERP part with zero production is normally harmless, yes?**

Usually it is. The data-consolidate skill in Anthropic's Claude for Manufacturing plugin calls this Class 6, a genuine one-sided record. Other examples are a machine in the CMMS (maintenance system) that appears in no production record, and a supplier with no purchase orders in the date window. An item master legitimately contains parts that are not currently running. The skill detects the class when the key is well-formed, no normalization produces a match, and the absence is consistent with the record's own type and dates. It proposes no fix and follows the rule "Report, do not alarm." The exception is a record that another source contradicts, so the skill checks for such evidence before calling a record nothing wrong.